A meal-kit company already runs a classifier that spots jailbreak attempts. Employees are asked to paste their text into it before sending anything to Claude, and almost nobody bothers. The developer who owns the classifier wants the check to happen automatically, ahead of the model.

Inference hooks do this for Claude Enterprise organizations, the only ones that have the feature. The company exposes its classifier as an AI security server, an HTTPS endpoint that answers verdict requests. Each item chosen for checking goes to that server and waits for an allow or deny verdict before Claude processes it. Out of the box, the checked items are prompts and tool calls. Checks on uploaded files and on their Microsoft Purview sensitivity labels (MIP labels) are in beta. An Owner or Primary owner configures the feature in claude.ai.